Dana joined an agency last week as a junior account coordinator. Her team handles client advertising from inside Claude, and she does not yet know how to find the available actions, pick the right client account, or deal with files.

The team uses Google Ads by Markifact, a plugin from Markifact in the Claude marketplace, and one of its three skills suits her position. The `getting-started` skill teaches how to use the Markifact plugin. It covers discovering and running marketing operations, selecting connections and accounts, and working with files.

The skill is meant for onboarding or for guidance on the plugin's workflow. That fits Dana's first days, and it also fits a more experienced teammate who needs a reminder of how connections and accounts are selected.